The header value `managed-agents-2026-04-01` is what Claude Platform requires for outcomes, the beta Claude Managed Agents feature that makes a session iterate toward a defined result. It is the only beta header listed as required for the feature. The same value is needed when collecting an outcome's deliverables, because filtering a Files API list by `scope_id` depends on it. In the Python SDK, that call passes it through `betas`:

```python
files = client.beta.files.list(scope_id=session.id, betas=["managed-agents-2026-04-01"])
```